Laps, zones, heart rate, power and pace, and personal records are among the workout details that Claude can go through for an athlete. So are power or pace curves, functional threshold power (FTP) and maximal oxygen uptake (VO2max). This level of detail is available for every workout, says the Claude marketplace listing for the plugin that provides it, which is called athletedata.